**Decision guide: does the Grafana (self-hosted) plugin fit your setup?**

Grafana (self-hosted) is a plugin for Claude Code, found in the Claude marketplace at claude.com/marketplace/plugins/grafana-mcp. Four questions settle whether it suits a team.

**Which kind of Grafana do you run?** The name does not restrict the plugin to self-hosted installations. It is for self-hosted Grafana or any Grafana with a service-account token, and Grafana Cloud instances work as well as self-hosted ones.

**Can the server run locally?** Claude Code reaches dashboards, Prometheus, Loki, alerting, incidents and OnCall through the Grafana MCP server, the piece that supplies the Grafana tools. With this plugin, that server is run locally in Docker.

**Is the work you want covered?** The plugin suits someone who wants to stay in the editor while managing dashboards, datasources, alerting rules, incidents and on-call schedules. Requests are made in natural language. They can include querying Prometheus metrics and Loki logs, creating and patching dashboards, managing contact points and deep-linking to specific panels. The service account's role matters here, because Viewer gives read access and Editor enables write operations.

**Will you need guidance on the server itself?** Two items are included: the Grafana server and `grafana-mcp-tools`. The second explains how to install, configure and use the Grafana MCP server, also called mcp-grafana. It addresses setup via Docker or binary, environment variables and CLI flags, and it also takes up choosing tools, RBAC (role-based access control) and best practices.